Every time Claude edits a file, Diego, a freelance web developer, types the same reminder: "now run the formatter". He wants that step to happen by itself, with no reminder and no reliance on anyone's memory.

A Claude Code hook fits this need. A hook runs something automatically at a point in Claude Code's lifecycle, such as after every file edit. What it runs can be any of five things: a shell command, an HTTP request, an MCP tool call, a prompt to a model, or a subagent. An MCP tool is one that an MCP server supplies from an external system, and a subagent is a separate assistant with its own instructions and context window.

For a formatter, a shell command is the natural choice. To ship it in a plugin, Diego saves the hook in `hooks/hooks.json` at the plugin root, under a top-level `"hooks"` key.